A research assistant asked Claude for a spreadsheet documenting its check of a paper's statistics. Looking at the result inside the chat, she sees the layout but can't work out how the numbers were calculated, and she wonders whether the filters she asked for exist.

In Claude.ai, the chat preview of an Excel verification workbook shows its structure. The real workbook contains the working formulas, conditional formatting that highlights issues, dropdown filters for exploring results, and detailed calculation notes. She should download the file and open it. There she can inspect the formulas, filter the results and read the notes behind each calculation. Opening the actual file shows her how the verification works and teaches techniques that she can apply when checking other papers.